The JVM's proxy settings, `-Dhttps.proxyHost` among them, are what the Anthropic Java SDK client uses by default. An application can therefore send its Claude API requests through a proxy with no change to its Java code. A client created as below, with no proxy call on the builder, follows those settings:

```java
AnthropicClient client = AnthropicOkHttpClient.builder()
    .fromEnv()
    .build();
```

To set a proxy in code instead, pass a `java.net.Proxy` object with the proxy's hostname and port to the builder's `proxy()` method.